Starting a warehouse-layout advisor that delegates to helper agents, a developer stares at an empty settings block and has no starting numbers for turns, timeouts or output size.

Anthropic's orchestration mode example, a single Python file whose agent fans work out to parallel subagents through the Claude API, offers a worked set. In a normal run, with the `DOC_TEST_MODE` environment variable unset, the values come to:

```python
MODEL = "claude-opus-5-6"
EFFORT = "xhigh"
REQUEST_TIMEOUT_SECONDS = 600
BASH_TIMEOUT_SECONDS = 60
TOOL_RESULT_MAX_CHARS = 8000
MAX_SUBAGENT_TURNS = 15
MAX_MAIN_TURNS = 30
```

Subagents get 15 turns and the main loop 30. The request timeout is 600 seconds, the bash timeout 60 seconds, and tool results are limited to 8000 characters. These are constants in the example's own file. The mode also relies on mid-conversation system messages, which need a supporting model and platform.